**Beginner here. If a cached prompt was created at 9:00 with a five-minute expiry, is it gone at 9:05 no matter what?**

Only if nothing reads it. In Claude prompt caching, each cache read resets the entry's timer, and the reset carries no extra charge. That's true for both lifetimes, the 5-minute TTL (time to live) and the 1-hour TTL.

In your example, a request with the same prefix that starts at 9:04 reads the entry and gives it another five minutes, counted from that request's start. One at 9:08 does it again. As long as requests sharing the prefix start less than 5 minutes apart, the 5-minute entry stays warm indefinitely.